`from anthropic import AsyncAnthropic` brings in the async counterpart of the `Anthropic` client in the Anthropic Python SDK. Its `messages.create` call is awaited, so it belongs inside an `async def` function, which `asyncio.run` then starts. The request still specifies `max_tokens`, `messages` and `model`.

```python
import asyncio
from anthropic import AsyncAnthropic

client = AsyncAnthropic()


async def main() -> None:
    message = await client.messages.create(
        max_tokens=1024,
        messages=[{"role": "user", "content": "Suggest a title for a travel blog."}],
        model="claude-opus-5-6",
    )
    print(message.content)


asyncio.run(main())
```